# How to Receive Live Network Quality Updates for Every Participant

These steps follow the service quality example for the Zoom Meeting SDK for Windows in the Zoom plugin of Anthropic's knowledge-work-plugins repository.

**1. Implement the event interface.** Derive a class from `IMeetingServiceEvent` and override `onUserNetworkStatusChanged`. This callback supplies real-time quality updates for all users, not just the local one.

**2. Read the four parameters.** `type` is a `MeetingComponentType` that says which medium is affected. `level` is the `ConnectionQuality` grade. `userId` is an `unsigned int` identifying the user. `uplink` is a `bool`, true for sending and false for receiving.

**3. Turn the type into a label.** `MeetingComponentType` has four values: `MeetingComponentType_Def = 0` for default or unknown, then `MeetingComponentType_AUDIO`, `MeetingComponentType_VIDEO` and `MeetingComponentType_SHARE` for screen share. A `switch` handles the three named media, and its `default` branch covers the rest.

**4. Warn on poor quality.** The example tests `level <= Conn_Quality_Bad` and prints a warning when the test passes.

```cpp
class MeetingServiceEventListener : public IMeetingServiceEvent {
public:
    void onUserNetworkStatusChanged(
        MeetingComponentType type,
        ConnectionQuality level,
        unsigned int userId,
        bool uplink
    ) override {
        const char* typeStr = "";
        switch (type) {
            case MeetingComponentType_AUDIO: typeStr = "Audio"; break;
            case MeetingComponentType_VIDEO: typeStr = "Video"; break;
            case MeetingComponentType_SHARE: typeStr = "Share"; break;
            default: typeStr = "Unknown"; break;
        }

        if (level <= Conn_Quality_Bad) {
            std::cout << "[WARNING] Poor " << typeStr << " quality detected!" << std::endl;
        }
    }

    // ... other IMeetingServiceEvent methods
};
```

The full example also logs the user ID, the label, the word "send" or "receive" chosen from `uplink`, and the level.